The head of a legal department notices that her team never wrote down who reads their contract write-ups or how long those should run. She wonders what Claude is supposed to do without that guidance.

The stakeholder-summary skill in the commercial-legal plugin of Anthropic's claude-for-legal repository looks first at the `## House style` section of this file:

```
~/.claude/plugins/config/claude-for-legal/commercial-legal/CLAUDE.md
```

That section is where it learns who reads stakeholder summaries and how long they should be. When nothing is specified there, the skill falls back on defaults: the reader is procurement or a department head, the length is two paragraphs at most, and legal terms of art are left out.

Because different audiences need different summaries, the skill also tells Claude to ask who the summary is for whenever context does not make that obvious.